One session in a Claude Code self-hosted environment (Team and Enterprise public beta) appears under more than one ID format. The session URL and lifecycle hooks use `session_...`, which hooks read from `CLAUDE_RUNNER_SESSION_ID`. Wrapper scripts get a `cse_...` form, and substituting `session_` for that prefix produces the URL's ID. To correlate wrapper records with hook records, the UUID variables work as well, since they match on both sides. A wrapper finds the canonical UUID in `CLAUDE_CODE_REMOTE_SESSION_UUID` and the tagged form in `CLAUDE_CODE_REMOTE_SESSION_ID`.